Hard calls in a firm's AI usage policy stay with the people who own them, whether that is the GC, the managing partner, an executive committee, the board, the head of IT or the head of HR. What they receive is a draft with the choices surfaced and no recommended position on those calls. Finalizing, distributing and publishing fall outside the remit of the tool that prepares it, the policy-starter skill in Anthropic's ai-governance-legal plugin (claude-for-legal repository).